When should a Java loop that tails a Claude Managed Agents session stop on an idle status? Only when the session is idle for a reason other than waiting on the client. If tool calls are paused for a decision, the client keeps reading the stream and replies to each call at the event that announced it. The stop reason that signals this waiting state is `requires_action`, and with the Anthropic Java SDK's beta session events the break is guarded by a check for it.

```java
// inside the loop over streamed session events
if (event.isSessionStatusIdle()) {
    // requires_action: stay on the stream
    if (!event.asSessionStatusIdle().stopReason().isRequiresAction()) break;
}
```